**Pull request description: replace Claude Opus 4.1 in the report generator (Python)**

**Summary.** The report generator calls Claude Models on Google Cloud (Google managed) through `AnthropicVertex`. It used `claude-opus-4-1@20250805` on region `"us-east5"`. Claude Opus 4.1 is deprecated, as are Opus 4.5 (`claude-opus-4-5@20251101`) and Opus 4 (`claude-opus-4@20250514`), so none of the dated Opus IDs was a candidate.

**How the change was produced.** I let Claude Code do the migration by entering the prompt below, then reviewed the diff.

```text
/claude-api migrate this project to the latest Claude Opus model
```

**Resulting call, after my review.**

```python
from anthropic import AnthropicVertex

client = AnthropicVertex(project_id="MY_PROJECT_ID", region="global")

message = client.messages.create(
    model="claude-opus-5-6",
    max_tokens=1024,
    messages=[{"role": "user", "content": "Summarize this week's sales."}],
)
```

**Please review these points.**

- *Model ID.* Claude Opus 5.6 is `claude-opus-5-6`, with no date suffix. The other non-deprecated Opus IDs are `claude-opus-5-5`, `claude-opus-5`, `claude-opus-4-8`, `claude-opus-4-7` and `claude-opus-4-6`.
- *Region.* The value had to change, because a regional endpoint like `"us-east5"` serves only Claude Sonnet 4.6 and earlier models. I set `"global"`, the recommended endpoint on `aiplatform.googleapis.com`. This job has no residency constraint, and global routing to any region with available capacity gives maximum availability. On Claude 4.5 and later models it also avoids the 10 percent premium of multi-region and regional endpoints.
- *Project setting.* Calls to Claude Opus 5.6 return a 403 error unless the project has data sharing turned on or zero data retention approved for that model. Confirm one of the two before merging.